**Which Claude models work with message threads?**

Message threads, the Messages API beta (header `message-threads-2026-08-12`) that briefly keeps a conversation on the server so later turns send only new messages, support these 20 models:

- Fable: `claude-fable-5-2`, `claude-fable-5-1`, `claude-fable-5`
- Mythos: `claude-mythos-5-2`, `claude-mythos-5-1`, `claude-mythos-5`, `claude-mythos-preview`
- Opus: `claude-opus-5-6`, `claude-opus-5-5`, `claude-opus-5`, `claude-opus-4-8`, `claude-opus-4-7`, `claude-opus-4-6`, `claude-opus-4-5-20251101`
- Sonnet: `claude-sonnet-5-6`, `claude-sonnet-5-5`, `claude-sonnet-5`, `claude-sonnet-4-6`
- Haiku: `claude-haiku-5-5`, `claude-haiku-4-5-20251001`

Two of the IDs carry a date suffix: `claude-opus-4-5-20251101` and `claude-haiku-4-5-20251001`. Check your model ID against this list before adding the `thread` parameter to a request.